`bypass_permissions_disabled` is a former value of the `reason` field that Claude Code passes to `SessionEnd` hooks, the hooks that run when a session ends. It was removed in Claude Code v2.1.234, and Claude Code no longer sends it. Any `SessionEnd` matcher that still lists it should drop it. The reasons in use are `clear`, `resume`, `logout`, `prompt_input_exit` and `other`.